Twelve developers on a mobile team have been passing archives of three Claude Code mods around in chat, and nobody is sure who has which copy. A mod is a plugin whose hooks run on Claude Code events. Their lead, Sibusiso, wants a single home for all three.

For a team, the fitting route is your own marketplace, which lists plugins for people to install. It can be a private repository with one directory for each plugin, so Sibusiso gives each mod its own directory and lists it there. Teammates install and update the mods with the `/plugin` commands.

To add that marketplace for everyone who works in the team's app repository, he registers it in that repository's settings. He runs `claude plugin validate` on each mod's directory before sharing it. Mods need Claude Code v2.1.287 or later.